**Q: I live in the terminal. I believe I can kick off design work from Claude Code rather than starting in Claude Design. True?**

That's true. Users who prefer to begin in Claude Code can ask for a design from their session, either on desktop or in the terminal. They can also use a command to create, edit, and sync design projects:

```
/design
```

Anthropic lists three things users can do from Claude Code. They can import a design into their codebase, turn their code into a live prototype, or let Claude carry a project all the way through.